**How do I turn sandbox mode on in Claude Code without leaving my session? And off again?**

One command handles both directions. Type this at the start of a message in your Claude Code session:

```
/sandbox
```

It is a toggle for sandbox mode, so you use the same command to switch it on and to switch it off. Keep in mind that `/sandbox` isn't offered everywhere Claude Code runs: it is available on supported platforms only. To see which commands your own setup provides, type `/` and look through the menu, or type `/` plus a few letters to filter the list.